After a rebrand, a ticket-resale marketplace wants its Claude service account to carry the new product name. A federation rule targets that account, and the developer worries that editing the name in Terraform will archive the account while the rule still points at it.

In the Anthropic Terraform provider, a rename replaces the service account with a new one. When a federation rule targets the account, this sequence applies:

1. Add `lifecycle { create_before_destroy = true }` to the service account.
2. Set `deletion_protection = false` on it, and apply that change by itself.
3. Edit the account's name, and apply.
4. Set `deletion_protection = true` again, and apply.

The first step fixes the ordering. With `create_before_destroy`, Terraform makes the new account and updates the federation rule first, and only then archives the old account.